An energy-audit tool builds its list of attached instruction folders from whichever boxes the auditor ticks, in the order they were clicked. The developer turned on prompt caching for the Claude API, and the hit rate swings from one request to the next.

Agent Skills are rendered into the system prompt in a fixed order, which makes them part of the prefix that prompt caching matches. An identical Skills list in `container` yields the same prefix and a cache hit. A different list, such as `[xlsx]` on one request and `[xlsx, pptx]` on the next, changes the prefix and misses.

The tool should send a consistent list in a consistent order. Its custom Skills are best pinned to specific versions too: with `"latest"`, a newly published version can invalidate the cached prefix if it alters the Skill's description.